Researchers at a quantitative finance team see Claude think for up to 35 minutes, and their Claude Code turns fail first. Their Claude apps gateway has `provider: anthropic` as the model's only upstream.

The administrator first confirms the cause. A developer reproduces the failure with `claude --debug-file ./claude-debug.txt` and searches that file for:

```text
Error streaming, falling back to non-streaming mode: Stream idle timeout - no chunks received
```

Next comes a value for `CLAUDE_STREAM_IDLE_TIMEOUT_MS`, the stream idle timeout, whose time covers the longest thinking pause. With this upstream, the default gives about 20 minutes, `900000` gives 30, and `1800000` gives 45. A 35-minute pause calls for `1800000`. The administrator delivers it as an `env` entry in a gateway policy in `gateway.yaml`, restarts the gateway, and has developers restart Claude Code.